Chat, conversations and workflow publishing are the subjects named by one group of computer vision plugin tools in the Claude marketplace. The chat tool is `agent_chat`, the two conversation tools are `agent_conversation_get` and `agent_conversations_list`, and the publishing tool is `agent_workflow_publish`. All four belong to the Roboflow plugin for Claude, where they share the `agent_` prefix.